**Q: What's `history.md` for, and is it empty when a matter is first opened?**

It starts with one entry. For each matter, the `/matter-intake` skill in the litigation-legal plugin (anthropics/claude-for-legal) creates `matters/[slug]/history.md` (`[slug]` being the matter's identifier), an append-only event log with the most recent entry at the top, and seeds it with the intake as entry zero:

```markdown
# History: [Matter Name]

Append-only event log. Most recent at top.

---

## [YYYY-MM-DD] — Matter opened

[Source, who brought it in, initial triage summary, outside counsel assigned, legal hold issued yes/no.]
```

That dated "Matter opened" entry states how the matter arrived, who brought it in, the initial triage summary, the outside counsel assigned, and whether a legal hold was issued.